Under customer-managed encryption keys (CMEK), Anthropic omits some details of Claude Code and Cowork use from its usage analytics in order to protect the organization's data. The Claude Enterprise Analytics API reflects the omission: code-change numbers and skill numbers can be zero or lower than actual use. An organization with CMEK should not rely on those numbers to measure how much it uses Claude Code or Cowork. Its connector numbers can be low as well.